Your `wrkspc_` workspace ID is listed in the Claude Console under **Settings > Workspaces**, but not every developer on Claude Models on Google Cloud (Anthropic managed) can open the Claude Console. Google Cloud IAM controls that, and of the three predefined roles, only `roles/claude.admin` on the project allows it. If you can't get in, ask someone who can open the Claude Console to send you the ID.